Priyanka is building a budgeting widget that shows up inside Claude conversations. It looks fine as a small card, but she wants users to be able to blow it up into a large view, and she isn't sure how Claude would know her widget can handle that.

Her widget is an MCP App, an interactive interface that appears in Claude's conversation, and MCP Apps negotiate display modes with the host. During `ui/initialize`, the app lists the modes it supports in `appCapabilities.availableDisplayModes`. The host answers with the modes it supports. Claude offers two: `inline` and `fullscreen`.

Priyanka should declare both modes at initialization. When a user wants the larger view, her app asks for the switch by sending `ui/request-display-mode`.